**Q: The chatbot in Claude Academy's "Claude with Amazon Bedrock" course has an MCP client and an MCP server in one codebase. I was going to copy that layout for my production app, since I figure it's the standard pattern. Is it?**

It isn't the typical pattern. That CLI chatbot puts both Model Context Protocol (MCP) components in a single codebase purely for educational purposes, so that learners can see how clients and servers interact with each other. Real-world projects typically implement only one of them. For your production app, decide by goal: write an MCP server if you're distributing a service to other developers, or write an MCP client if you're connecting to existing third-party MCP servers.